**Q: Building a JSON body for the Claude Tag API, should `slack_workspace_id` be Slack's `T` ID or our `wrkspc_` workspace ID?**

Neither. In request bodies and responses of the Claude Tag API (beta, Claude Enterprise organizations only), `slack_workspace_id` holds the `id` that this API issues for the workspace, which starts with `slws_`. Likewise, `slack_channel_id` holds the API's channel `id`, which starts with `slch_`.

Slack's own IDs do appear in bodies and responses, but always nested under `slack`, as `slack.workspace_id` and `slack.channel_id`. An ID starting with `wrkspc_` identifies a Claude Platform workspace and is unrelated to Claude Tag. The meaning flips in query parameters, where the same two names take Slack's own IDs.